**Credentials in MCP programmatic tool calling**

In Model Context Protocol (MCP) programmatic tool calling, also called code mode, the host holds API keys, authorization tokens and other credentials and never exposes them to the code the model generates. The script calls typed functions, and the host adds authentication as it forwards each call to an MCP server. This TypeScript call to an example function generated from a logging server's tool schema carries no key or token:

```typescript
const logs = await logging_getLogs({
  level: "error",
  since: Date.now() - 3600000,
});
```